Base rates for Claude Mythos 5.2 are $8 per million input tokens and $40 per million output tokens (MTok). The Batch API takes 50% off input and output alike, which brings them to $4 and $20 per MTok. Only organizations verified through Anthropic's verification programs can use Mythos 5.2, and they pay the same prices as for Claude Fable 5.2.